**Enforcing a login method beyond the terminal in Claude Code Enterprise**

Logins through the VS Code extension, the SDK, `setup-token` and `install-github-app` came under Enterprise login-method enforcement in Claude Code 2.1.212. Until that version, the enforcement reached only the terminal, leaving those four entry points outside it. The Enterprise setting that began applying to all of them is `forceLoginMethod`.